A perfume lab's formulation assistant shows a side panel titled "Second opinion," filled with whatever a consulted model told the main one. The chemists want a newer consultant but refuse to touch the main model.

The advisor tool, which is in beta, allows that. In it, an executor model does the work and an advisor model gives guidance. Every executor model accepts Claude Fable 5.2 as its advisor, so the developer keeps the current executor and sets `model` in the advisor tool definition to `claude-fable-5-2`.

The side panel needs attention first. A Claude Fable 5.2 advisor returns its advice encrypted, which affects any code that reads the advice text, as this panel does. Changing the advisor's `model` is also an edit to `tools`, so the switch should be made in new conversations.